**Q: The geometry estimate suggested switching to rectangular bar to cut roughing time. I take it claude-for-manufacturing keeps that idea off the customer quote even if I'd phrase it as a friendly suggestion?**

Correct. In the claude-for-manufacturing plugin's geometry estimate contract, ideas for making a part more cheaply are held in `cost_down_proposals`. The `quote-build` skill puts them on the internal sheet only, and they never appear inside the customer quote, in any wording. The contract treats such a proposal as an idea for the estimator, not a change offered to the customer. Its worked example includes one:

```yaml
cost_down_proposals:
  - { idea: "Rectangular bar 1.375 x 2.125 in instead of 2.5 in round", why: "Removes most of the profile roughing in op 20", what_it_would_change: "Material line and op 20 run time. Internal only — the drawing calls for MS-4140-BAR round" }
```